# How to control how often Claude searches the web

Claude decides for itself when to use the web search tool, but a developer has two levers in the Messages API: the system prompt and the `max_uses` parameter. They do different jobs.

**Step 1: Know the default behavior.** With web search available, Claude skips the search when a request rests on stable knowledge. That covers established facts, math, science fundamentals and coding concepts, along with creative writing, brainstorming, greetings, conversational turns, and analysis of content already in the conversation.

**Step 2: Steer with the system prompt.** Instructions there can push Claude to search more readily or to favor direct answers. This adjusts Claude's tendency without enforcing a limit.

**Step 3: Cap with `max_uses`.** To enforce a ceiling on the number of searches in a turn, set `max_uses`. In the Messages API it goes on the `web_search` tool entry in `tools`, the same place as domain lists and `user_location`. This Python SDK request uses basic search with `claude-opus-5-6` and allows at most five searches:

```python
client = anthropic.Anthropic()

response = client.messages.create(
    model="claude-opus-5-6",
    max_tokens=4096,
    messages=[{"role": "user", "content": "What's the weather in NYC?"}],
    tools=[{"type": "web_search_20250305", "name": "web_search", "max_uses": 5}],
)
print(response)
```

**Step 4: Check which product you are using.** Claude Managed Agents handles web search differently. There it is on by default in the agent toolset, and it comes without `max_uses`, `citations` or `cache_control`, so the cap shown above is a Messages API setting.